A verification paragraph in the system prompt tells Claude Sonnet 5.5 to run a real check before it reports a code change as done. The check can be the project's tests, its type-checker, its build, or the changed command itself. Add the paragraph when transcripts show completed changes but no test or build output. At `low` effort, it makes skipped or superficial checks rare, leaves task quality with no measurable change, and raises the cost per task only slightly.